# Code review: a Python Agent SDK cell meant to start a dynamic workflow

The author wants the Claude Agent SDK to run a dynamic workflow, the Claude Code feature in which Claude writes an orchestration script and the runtime executes it. The session's model is `claude-sonnet-5-5`. The submitted notebook cell:

```python
from claude_agent_sdk import ClaudeAgentOptions

options = ClaudeAgentOptions(allowed_tools=[])
prompt = "/effort ultracode Fact-check investor_update.md against sources/."
```

**Comment 1: the allowlist.** Triggering a workflow from the SDK takes two things, and this cell has neither. The first is the `Workflow` tool in `allowed_tools`.

**Comment 2: the prompt.** The second is a plain-language request for a workflow. `/effort ultracode` is a mode of the interactive Claude Code CLI, which also has a keyword trigger. An SDK prompt needs only a direct phrase like "use a workflow to…", which Claude takes as an opt-in to scripted orchestration in place of turn-by-turn work.

**Comment 3: no version guard.** Add an assertion that the installed SDK is at least 0.2.90, comparing a tuple of ints parsed from `claude_agent_sdk.__version__`. The message should tell the reader the remedy: re-run the install, then restart the kernel.

Revised cell:

```python
import re
import claude_agent_sdk
from claude_agent_sdk import ClaudeAgentOptions

m = re.match(r"(\d+)\.(\d+)\.(\d+)", claude_agent_sdk.__version__)
sdk_version = tuple(int(g) for g in m.groups()) if m else (0, 0, 0)
assert sdk_version >= (0, 2, 90), (
    "claude-agent-sdk is too old for dynamic workflows - "
    "re-run the install cell, then restart the kernel"
)

options = ClaudeAgentOptions(allowed_tools=["Workflow"])
prompt = "Use a workflow to fact-check investor_update.md against sources/."
```

A version string that the pattern cannot match falls back to `(0, 0, 0)`, so the assertion fails in that case as well. Before merging, extend `allowed_tools` with the tools the workflow's subagents need, because they inherit that list.